**Q: How do I actually redeem a limit reset in Claude?**

It takes three steps, and you can do them in Claude on the web, Claude Desktop or Claude Mobile:

1. Open Settings > Usage.
2. In the Limit resets section, click "Reset for free."
3. Click "Reset for free" again to confirm.

The reset then restores usage according to its type, such as the five-hour session limit or the weekly usage limit. Be sure before you confirm, as a used reset can't be undone. Limit resets are given occasionally to eligible plans. The button isn't currently available in Claude Code in your terminal or IDE, so use one of the three places above.